**Code review: a TypeScript script that asks Claude about a local file**

The submitted file is an ES module (ESM) written in TypeScript, using the Claude API SDK `@anthropic-ai/sdk`. Imports are omitted here.

```typescript
const client = new Anthropic({ apiKey: "your-api-key" });
const notes = fs.readFileSync(path.join(__dirname, "notes.txt")).toString();

const response = await client.messages.create({
  model: "claude-opus-5-6",
  max_tokens: 16000,
  messages: [{ role: "user", content: notes }],
});
console.log(response.content[0].text);
```

**Line 1, the key.** The `apiKey` option exists for cases where a specific key must be injected. Nothing in this script calls for that, so `new Anthropic()` is the better choice.

**Line 2, the path.** ES modules define neither `__dirname` nor `__filename`. This line will crash at runtime with `ReferenceError: __dirname is not defined`. Since `notes.txt` sits beside the script, compute the script's directory from `import.meta.url`. Had the file been located relative to the working directory, a bare relative path like `fs.readFileSync("./notes.txt")` would do.

**Last line, the output.** `response.content` is an array of `ContentBlock`, a union discriminated by `type`. Reading `.text` from element zero without narrowing is a TypeScript error. Check each block's type first.

The revised version:

```typescript
const client = new Anthropic();
const here = path.dirname(fileURLToPath(import.meta.url));
const notes = fs.readFileSync(path.join(here, "notes.txt")).toString();

const response = await client.messages.create({
  model: "claude-opus-5-6",
  max_tokens: 16000,
  messages: [{ role: "user", content: notes }],
});
for (const block of response.content) {
  if (block.type === "text") {
    console.log(block.text);
  }
}
```